**What do I need on hand before I can update or delete one of my end customers' user profiles?**

Two things. The first is the user profile's ID, the value starting with `uprof_` that you stored when you created the profile for that end customer. The second is a set of credentials for the organization that created the profile. Use the same credentials you created it with.

Those requirements are the same for each management task on Claude Platform: checking whether Anthropic has restricted or banned the profile, updating it when the customer's details change, and deleting it when they leave. The ID goes in the path of the call, as in `GET /v1/user_profiles/{id}` or `POST /v1/user_profiles/{id}`.